A team shipping GPL code inside a distributed binary, serving AGPL code as SaaS, or using SSPL software while building a managed service would see its finding marked at the top severity level. So would a team relying on a load-bearing package whose license nobody can determine. These cases fall under triggered strong copyleft, a non-OSI license in real conflict with the business model, and an undeterminable license. All three earn the 🔴 Critical rating in `/oss-review`, the open source compliance skill in the ip-legal plugin of Anthropic's claude-for-legal.